**Four dates that reshaped the Claude Platform lineup in summer 2026**

Between late July and mid-August 2026, developers on Claude Platform saw a model arrive, another leave, a price settle, and a Console tool change its name.

The arrival came on July 24. Anthropic released Claude Opus 5, addressed in requests as `claude-opus-5`, and called it a step-change improvement over Claude Opus 4.8. Its price matched the older model's at $5 / $25 USD per MTok (million tokens). Five platforms carried it at launch: the Claude API, Claude in Amazon Bedrock, Claude Platform on AWS, Claude Models on Google Cloud (Google managed), and Claude in Microsoft Foundry.

Twelve days later, on August 5, Claude Opus 4.1 was retired. From then on every Claude API request naming `claude-opus-4-1-20250805` returned an error, and Anthropic pointed users to Claude Opus 5 as the upgrade. One route stayed open for researchers, who could request ongoing access through the External Researcher Access Program.

August 10 brought news about Claude Sonnet 5. An increase to $3 / $15 USD per MTok had been scheduled for September 1, 2026; Anthropic cancelled it and made the introductory $2 / $10 USD per MTok the standard price.

On August 18, the Claude Console's Workbench became playground, found at platform.claude.com/playground. It supports every parameter of the Messages API, includes templates that demonstrate features such as code execution and web search, and shows the full SDK request together with the API response for each run.